The dedicated client for Claude Platform on AWS ships in Anthropic's client SDK and is in beta. Claude Platform on AWS is the Claude platform that Anthropic operates and that customers access through an AWS account. The client does three jobs: it signs requests with AWS Signature Version 4 (SigV4), it constructs the base URL from the AWS region, and it sends the `anthropic-workspace-id` header, which identifies the workspace that a request targets. Its name depends on the language, for example `AnthropicAWS` in Python and `AnthropicAws` in TypeScript.